Step 2 of the material-contract-schedule skill, in Anthropic's claude-for-legal corporate-legal plugin, applies the purchase agreement's Material Contract definition to the diligence findings. Each contract reviewed in diligence gets a row in a table showing which prongs (conditions of the definition) it meets and whether it is included on the schedule. In the template, CoC stands for change of control:

```markdown
| Contract | Meets prong(s) | Include |
|---|---|---|
| [name] | [$X+ annual value; CoC provision] | Yes |
| [name] | [none] | No |
```